**Q: I'm building a little tutoring bot and want to give Claude a system prompt. I understand the `messages` list with its user and assistant turns, but where in the request can the system prompt go?**

The Claude Messages API has a parameter for it. To include a system prompt in a `POST /v1/messages` request, you can use the top-level `system` parameter. Top-level means that `system` sits directly in the request body, at the same level as `max_tokens` and `messages`, rather than nested inside one of the message objects. Your tutoring conversation itself, meaning the prior `user` and `assistant` turns that the model continues from, goes in the `messages` array.